**Should my retry logic handle a model that has been retired?**

*My wrapper around the Claude Messages API retries anything that fails. I assumed a retired model just gets slow or flaky for a while. Is that right?*

No. In the Claude model lifecycle, Retired means the model can no longer be used at all, so requests that name it fail. On the Claude API, the Messages API answers such a request with HTTP status 404 and the error type `not_found_error`. Retrying the same model ID doesn't help, since the model is unavailable. Point the request at an active model instead. The stage you may have in mind is Deprecated, where a model still works but is likely to be less reliable than an active one.